**When the browser step of Claude Code login doesn't go as expected**

Two things can interrupt the browser step of a Claude Code login. If sign-in ends with a login code on the browser page and no redirect back, that code belongs in the terminal, at the prompt reading `Paste code here if prompted`. If no browser opens by itself in the first place, the login URL has to be pasted into one by hand, and pressing `c` puts that URL on the clipboard.